**Supporting skills when the model cannot read files**

A model without file-reading capabilities can still use Agent Skills. In that case the developer of the agent either gives the model a dedicated tool for getting at skill content or writes code that places the content into the prompt. Neither workaround is required when the model is able to read files, because it can then open each skill's `SKILL.md` file on its own.